**Q: For a Zoom Granular scope that works across everyone on the account, the last part should be `account`, right?**

Not quite. Account-wide access uses `admin`, while `account` refers to account settings. In a Granular scope, Zoom's newer four-part type, the final segment is called the access level. The OAuth skill of the partner-built Zoom plugin in Anthropic's knowledge-work-plugins repository describes three of them:

| Level | Access | Example |
|---|---|---|
| `user` | Own data | `meeting:read:meeting:user` |
| `admin` | Account-wide | `meeting:write:meeting:admin` |
| `account` | Account settings | `account:read:settings:account` |

To write meetings account-wide, then, the scope is `meeting:write:meeting:admin`. A scope ending in `user` reaches only the user's own data.